**Focus view and Cedar highlighting in Claude Code 2.1.97**

Focus view is a display toggle that Claude Code 2.1.97 added in `NO_FLICKER` mode, bound to `Ctrl+O`. It shows three things: the prompt, a one-line tool summary with edit diffstats, and the final response. Version 2.1.97 also added syntax highlighting for Cedar policy files, which use the extensions `.cedar` and `.cedarpolicy`.